**My agent's logs show `cache_read_input_tokens` staying tiny while `input_tokens` is huge on every turn. Normal for a Claude agent loop?**

It's a warning sign. In an agent loop on the Claude API, most input tokens should be cache reads, meaning tokens served from the prompt cache. Compare `cache_read_input_tokens` in each response's `usage` with the sum of `input_tokens` and `cache_creation_input_tokens`. When reads are small next to that sum, check two things. First, confirm that prompt caching is actually engaged for these requests. Second, confirm that the prefix, the opening portion of the prompt, stays the same from one request to the next.